Before consolidating three AWS integrations into one, the developer of a network-configuration tool checks a single dependency. The tool uses Claude Mythos 5 to write router and switch configs for whole campuses, and those answers have to be finished across more than one request.

The tool depends on Resumable Messages, the beta behind `resumption-2026-10-08`, where a paused turn comes with a resumption token that lets a later request continue from the stopping point.

With Claude Mythos 5, only Amazon Bedrock offers the feature among the AWS options, on the Messages API and outside AWS GovCloud. Amazon Bedrock (bedrock-runtime) covers Claude Mythos 5.2 and Claude Mythos 5.1 but not Claude Mythos 5, and Claude Platform on AWS has no Claude Mythos model for this beta. To keep Claude Mythos 5, the developer consolidates on Amazon Bedrock.